**I've done plenty of cross-account IAM. Is the external ID the only guard on the EFS transcripts and review roles?**

It is one of several. In the Amazon S3 Terraform setup file for a customer-held bucket with Enterprise Frontier Safeguards (EFS) on Claude Platform, the trust policy of both roles allows `sts:AssumeRole` from Anthropic's AWS account only when all of these hold:

1. The caller's `aws:PrincipalOrgID` is Anthropic's AWS organization.
2. The `sts:ExternalId` matches.
3. The `sts:SourceIdentity` is one that the role allows.
4. The caller's `aws:PrincipalArn` matches that role's caller pattern (`ArnLike`).
5. The caller is not a role under a path (`ArnNotLike`).

A second statement, `AnthropicRolesNameTheirPurpose`, allows `sts:SetSourceIdentity`. It repeats every condition except the external ID.